`k12-lesson-differentiation`, one of the agent skills in Claude for Teachers, has a limited scope: it adapts a lesson that the teacher brings or names. Creating a lesson from scratch is outside it. If a teacher requests a new lesson and asks for differentiated or leveled materials with it, that is the job of `k12-lesson-plan-creation`, which handles it as one package. The differentiation skill is also not meant for grading, rubrics, assessment feedback or quizzes.